**The HIPAA configuration for Claude Code and Cowork**

"The HIPAA configuration" is a configuration that an organization's Primary Owner applies to two products: Claude Code (local mode) and Claude Cowork (local mode). It matters for coverage under Anthropic's Business Associate Agreement (BAA). Applying it is a separate step from enabling HIPAA for the organization, which on Claude Enterprise means activating HIPAA compliance in organization settings under "Data and privacy" and accepting the BAA. An organization can have HIPAA enabled without having applied the HIPAA configuration.